**Coding sessions without the claude.ai connectors**

Ravi is a freelance web developer with several connectors set up on claude.ai. They appear in his Claude Code sessions as well, where he has no use for them. He does want to keep one test server that he passes on the command line with `--mcp-config`.

The Boolean setting `disableClaudeAiConnectors` fits. It turns off the claude.ai MCP connectors that Claude Code fetches itself, and it is allowed in any settings file: user, project, local or managed. The default is `false`, which is why Claude Code has been fetching his connectors. Ravi adds this to `~/.claude/settings.json`:

```json
{
  "disableClaudeAiConnectors": true
}
```

Servers passed explicitly with `--mcp-config` are unaffected, so his test server keeps working. To block only individual connectors, he would use `deniedMcpServers` instead.